**When the sample categories miss an application's rule**

An application may have a moderation requirement that no category in a sample list describes, such as keeping minors from creating content on a website. With Claude, the developer can handle that by editing the list of content types considered unsafe, since it is customizable to specific needs. In the case of minors, the site could extend its unsafe categories with an entry named "Underage Posting".